# Conversation at the desk: "I fixed the bucket, so why is it still unhealthy?"

Two engineers run an organization on the Claude API with organization webhooks (beta). Their customer-owned storage bucket, which the Admin API calls External Storage, failed Anthropic's daily check yesterday.

**Ana:** I repaired the bucket an hour ago, and `status.healthy` still reads `false`.

**Ben:** Getting the bucket doesn't test it. The flag shows the outcome of the latest check that reached a result, and `status.last_checked_at` gives the time of that check. It usually stays `false` until the next check passes.

**Ana:** Then I'll wait for `external_storage.recovered`.

**Ben:** That event usually comes within minutes of the next daily check that passes, but it might never arrive. Get the bucket again to confirm the fix. Either storage event can be missed, so you could also see two `external_storage.failed` events in a row, or a recovery with no failure ahead of it.

**Ana:** Does our handler need separate logic for each?

**Ben:** Not at the start. For both, return `2xx`, get the bucket named in `data.id`, and act on `status.healthy`.

**Ana:** What puzzles me is that objects kept landing the whole time.

**Ben:** A changed setting fails the check too, such as an added lifecycle rule, even when writes succeed. The reverse also happens. If only the IAM roles for Transcripts and Safety Cases fail, the check can pass, both events might be missed, and the flag might not change. We have to watch for those objects ourselves.

**Ana:** And once the flag turns `true`?

**Ben:** Tell our Anthropic account team that the bucket works again. They can then confirm whether Anthropic needs to recover data from the time it failed.